Subagents that have already ended appear in Claude Code's `/tasks` view under a row named **Earlier in this session**. If you would rather not see that row, it can be hidden with an environment variable. The name is `CLAUDE_CODE_SUBAGENT_HISTORY`, and the value that removes the row from view is `0`. In `~/.claude/settings.json` it looks like this:

```json
{
  "env": {
    "CLAUDE_CODE_SUBAGENT_HISTORY": "0"
  }
}
```